`channels:join` is a Slack scope requested by the Claude app for Claude Tag. It lets Claude add itself to a public channel in three situations: a member selects one of Claude's suggested-channel buttons, a member approves a message that Claude drafted in a direct message for that channel, or the channel's name matches an auto-join channel pattern that an admin set. Claude cannot join private channels this way.